Claude Academy's Teaching AI Fluency course points out that AI-enhanced assignments generate an increased volume of content, and it offers practical strategies for managing that volume. The lesson "Designing assignments for AI Fluency" recommends using detailed rubrics, emphasizing peer review, conducting lightning round conferences and sampling student work selectively.